**MCP toolset (Claude Managed Agents)**

An MCP toolset is a Claude Managed Agents extension pattern that points the agent at an external server implementing the Model Context Protocol (MCP). It is one of three such patterns; the other two are custom tools and `resources=` mounts. In the Python SDK, the agent definition lists the server under `mcp_servers` and refers to it by name from a tool entry of type `mcp_toolset`.

```python
mcp_servers=[
    {
        "type": "url",
        "name": "github",
        "url": "https://api.githubcopilot.com/mcp/",
    }
],
tools=[
    {
        "type": "mcp_toolset",
        "mcp_server_name": "github",
        "default_config": {
            "enabled": True,
            "permission_policy": {"type": "always_allow"},
        },
    }
],
```